**Got "Unknown command" in Claude Code. What now?**

If the message ends with a suggestion, as in `Unknown command: /hepl. Did you mean /help?`, run the suggested name. When there is no suggestion, or it isn't the one you wanted, type `/` and then part of the name to see which commands your current session offers.

Sometimes the command is documented and spelled correctly but still comes back as unknown. In that case, find its row in the Claude Code commands reference and read the requirement listed there. A command can be missing from a session because of something like your platform, plan, or authentication method.